The `/seo-audit` skill in Anthropic's Marketing plugin (anthropics/knowledge-work-plugins) runs an on-page SEO (search engine optimization) audit of key pages: the homepage, top landing pages and recent blog posts. For title tags, it checks that they are present, unique, within 50-60 characters and include the target keyword. For meta descriptions, it checks that they are present, compelling, within 150-160 characters and include a call to action.